Sending one million input tokens and generating one million output tokens at accelerated speed costs $60 on Claude Opus 5 ($10 plus $50) and $48 on Claude Opus 5.5 or Claude Opus 5.6 ($8 plus $40). These are Anthropic's rates for fast mode, the premium option that gives up to 2.5x higher output tokens per second. On Opus 5 the feature is a research preview. On Claude Models on Google Cloud (Google managed), Google Cloud decides the price instead, Opus 5.6 included.